A successful save in the Claude Console doesn't prove that Transcripts and Safety Cases will reach your bucket. In Enterprise Frontier Safeguards (EFS, in beta), they might not arrive if the Case bucket differs from the Safety data bucket. To avoid this, connect one bucket under **Storage destinations** on the Data retention page. Then choose that storage destination twice for the workspace, once under **Sealed Safety Data storage** and once under **Safety Case and Transcript storage**.